The schedule-season-change skill in Seasonal Planner for Etsy, a plugin from the Claude marketplace, schedules seasonal tag changes so that they go to Etsy listings on a chosen day. It can also show what is scheduled and cancel it. The skill's description says to use it when a seller wants holiday tags to go live later or on a date.